The architecture wiki for a wind-farm maintenance assistant records where each processing step runs, and the operations team wants that map to stay accurate after an upgrade to Claude Sonnet 5.6. The assistant has one deployment on Amazon Bedrock and another on Microsoft Foundry, so its developer has one setting to check on each.

On Amazon Bedrock, the setting is the prefix of the model ID. In `global.anthropic.claude-sonnet-5-6`, `global` allows AWS to route requests worldwide. Holding requests in one geography takes that geography's prefix. Claude Sonnet 5.6 might not take the prefix the team uses today, so the developer confirms which prefixes the model accepts before switching.

On Microsoft Foundry, the model ID is `claude-sonnet-5-6` and the setting is the hosting option. It is chosen when deploying with **Custom settings**, and it determines where prompts are processed.